A Python project written when the Anthropic SDK for the Claude API relied on `httpx` has two aids for reaching version 1.0, which runs on `httpx2`. A developer who wants to read about the changes can open the v1 migration guide in the `anthropic-sdk-python` GitHub repository. The other aid is a command, `/claude-api upgrade python`.

```text
/claude-api upgrade python
```